The Tasks and Events WG and the Transports Working Group divide related work in Model Context Protocol (MCP) governance. Tasks, durable execution, event callbacks, subscriptions and application-level delivery semantics are owned by the Tasks and Events WG. Binding-specific carriage and guarantees are owned by the Transports Working Group. Coordination happens where Tasks and durable execution depend on multi-round-trip requests, request association, stateless operation or binding behavior.